For recurring diligence briefs, the deal-team-summary skill in Anthropic's corporate-legal plugin (anthropics/claude-for-legal) tells Claude to lead with deltas, meaning what changed since the last brief. It lists four kinds: new findings, findings upgraded or downgraded in severity, findings resolved (consent obtained, or an issue clarified away), and coverage movement. The skill's reasoning is that deal leads care more about movement than state.